Anthropic's `k12-lesson-differentiation` skill, which adapts a lesson into Below, At and Above tiers, sets a default for primary sources in its social studies reference: all tiers use the same one or ones. Rule R6 permits a single kind of exception. Source complexity may be adjusted for the Below tier, for example by providing an annotated excerpt in place of the full document, but only if the core analytical task is fully preserved.